The `bash_20250124` tool contract describes a persistent shell session. Anthropic's Python orchestration mode example for the Claude API, a multiagent loop on `claude-opus-5-6`, departs from that contract for clarity and runs each call in a fresh subshell. A production agent should back the tool with a long-lived shell instead, so that the working directory, the environment and the `restart` action behave as documented for the tool.